A project may already have requirements, design notes or a written specification, along with code and tests, when it comes to use SpecSheriff. The plugin, listed in the Claude marketplace, has a skill that converts those documents into nodes of the specification and uses SpecTags to bind the existing code and tests to the rules. That skill is called spec-adopt.